**I'm having Claude Sonnet 5 translate whole manuals, and the longest ones won't fit in 128K output tokens. Must I split them up?**

Not necessarily. The 128K figure is Claude Sonnet 5's output limit on the synchronous Messages API. The Message Batches API raises the ceiling to 300k output tokens when you send this beta header:

```
output-300k-2026-03-24
```

Both conditions are needed: the request has to go through the Message Batches API, and it has to carry the header. The higher limit is a beta feature.

Moving the job there also halves the bill, since the Batch API takes 50% off Claude Sonnet 5's input and output prices, whose base rates are $2 and $10 per million tokens. A translation longer than 300k tokens would still need splitting.